"The GitHub connector is not enabled for your organization." is a message that the **Claude Ship** page (https://claude.ai/admin-settings/claude-ship) can show while you set up PR Steward, the Claude Code feature that watches GitHub pull requests. To resolve it, go to **Organization settings > Connectors** at https://claude.ai/admin-settings/connectors and turn on the GitHub connector for your Claude organization.